**Decision guide: where the invention-intake skill tells Claude to hold back**

The `/ip-legal:invention-intake` skill in Anthropic's claude-for-legal repository screens invention disclosures as a first pass. At several points its instructions have Claude stop, wait or withhold a conclusion.

**Is the practice profile ready?** The profile is the file `~/.claude/plugins/config/claude-for-legal/ip-legal/CLAUDE.md`, and Claude is to read it ahead of the disclosure. A missing file, or one with placeholders left in it, means stopping and running `/ip-legal:cold-start-interview`.

**Does the practice handle patents?** A profile that shows only trademark work or only copyright work, with no patent practice, makes this skill the wrong tool. Claude is to say so and send the user elsewhere.

**Is the disclosure complete?** After asking its intake questions, Claude is to wait for the answers. The skill rules out proceeding on a half-disclosure and gives its reason: screening "a new machine learning thing that helps users" is worse than no screen.

**Did a form arrive?** A formal invention disclosure form (IDF), whether from an IPMS or a template, narrows the questioning. Claude is to extract the fields from the form and ask only about the gaps.

**Does the invention look obvious, or clearly not?** The obviousness screen asks whether a person of ordinary skill in the art (POSA) would have reached the combination given what is known. Because this is a screen and not a § 103 analysis, Claude may flag the point for further investigation but is never to conclude that the invention is obvious or non-obvious.